**Tying each form-processing step to a script in an Agent Skill**

Processing a form can take five stages: analyzing it with `scripts/analyze_form.py`, creating a field mapping by editing `fields.json`, validating that mapping with `scripts/validate_fields.py`, filling the form with `scripts/fill_form.py`, and checking the result with `scripts/verify_output.py`. An Agent Skill can present each stage as an unchecked markdown box that names its script or file, beginning like this:

```markdown
Progress:
- [ ] Step 1: Analyze the form (run `scripts/analyze_form.py`)
- [ ] Step 2: Create field mapping (edit `fields.json`)
```

Steps 3 through 5 continue in the same style. The result is a workflow checklist, which helps the agent track its progress.